An idle event is the wrong cue for two kinds of tool call in Claude Managed Agents (beta). With async tools, the client answers every call at that call's own event and not from an idle. The threads of a dynamic workflow run, a mechanism for work with many pieces, cross-post their calls to the primary thread, and the client answers those as each event arrives, without waiting for an idle with `requires_action`.